The Support contacts section of Claude Enterprise organization settings is where a Primary Owner or Owner chooses who can reach Anthropic's human support team. Configuration takes four steps, and the groups to be designated must already exist:

1. Find the section and toggle the feature on.
2. Select the groups whose members should receive human support.
3. Check or uncheck Always include Admins and Owners, which controls whether Admins and Owners can reach human support.
4. Save the changes.